Logs from an auction house's network-update worker show three kinds of refusal, and the worker answers all of them by sleeping ten seconds and resending. One kind never clears.

On the IP allowlist Admin API (beta, header `admin-ip-allowlist-2026-10-22`), each error calls for its own retry:

- 409 `ip_allowlist_busy`: another change to the organization was in progress. Wait a few seconds and send the request again.
- 409 `ip_allowlist_version_mismatch`: the `ip_ranges_version` sent doesn't match the stored list. Read the list, apply the change to it, and send the result.
- 429: a rate limit was exceeded. Wait for the time in the `retry-after` header.

The mismatch is the one that a plain resend doesn't address. As for rate limits, each organization gets 300 reads and 60 writes per minute, separate from other Admin API endpoints. A write that changes nothing still counts.